How does Go code find the ID of a GitHub repository resource after the Claude Managed Agents session has been created? It asks for the session's resources by session ID and reads the answer from `Data`, where an expression like `listed.Data[0].ID` gives the first resource's ID.

```go
listed, err := client.Beta.Sessions.Resources.List(ctx, session.ID, anthropic.BetaSessionResourceListParams{})
if err != nil {
    panic(err)
}
fmt.Println(listed.Data[0].ID)
```

A resource here means something attached to the session, such as a mounted repository. The lookup method is `client.Beta.Sessions.Resources.List`.